**`pricing.models` as a prerequisite for budgets**

`pricing.models` is where an unpriced model gets its price on a self-hosted Claude Managed Agents server. That matters because a session can't be given a budget if any of its models has no price. An ID that was added or mapped and doesn't start with a known model's ID needs an entry, with prices in US dollars per million tokens:

```yaml
pricing:
  models:
    acme-sonnet:
      input: "3"
      output: "15"
```